**Working around `strictPluginOnlyCustomization: hooks` for a Claude Code skill**

When managed settings list `hooks` in `strictPluginOnlyCustomization`, a personal or project skill that declares `hooks` loses its `allowed-tools` pre-approval, unless it is one of the exempt skills. The fix is to delete `hooks` from the skill's frontmatter, since those hooks don't run under that setting anyway. If you want to keep the hooks, move the skill into a plugin that you install from a marketplace.